**Questions and answers: which figures reach an alts brief**

The alts-brief skill in Anthropic's Claude for Financial Advisors plugin restricts the numbers Claude may put in an alternative-investments brief. These answers cover inline reads, meaning reads Claude finishes itself after a subagent dispatch fails to deliver, and conflicts between systems.

*A platform answers in sentences rather than fields. What counts as a usable figure?* In an inline read of such a platform, a field is filled only from a figure the platform labels as that field.

*What if the platform describes something close but doesn't hold the field?* Claude is told to quote the platform's own words. Turning those words into a figure is never allowed.

*Can platform-specific instructions change how the read is done?* In part. Before its first inline call, Claude lists `${CLAUDE_PLUGIN_ROOT}/providers/`. When a folder named for the platform is present, Claude reads all of its files and follows them throughout the read. Where they differ from the skill's general rules on wording a question, on the number of calls in a conversation, or on a reply an answer needs, the provider file governs. The household being read is outside its reach.

*The advisor brings up another system partway through gathering. Does its data go straight in?* It does not. The check on which platform is the book of record for the liquid book recurs, and Claude asks again before merging.

*Two systems were pulled anyway and differ by orders of magnitude for one household. Which numbers appear?* The Magnitude-Conflict Convention applies. The brief names the conflict, and the outlier's figures are excluded from every table and total rather than quoted as evidence.